**Why a login redirect never starts sign-in**

Sofia put her team's MCP server behind the company gateway, which sends any visitor without credentials to a web login page. That works for people in browsers, yet when users add the server in Claude Desktop, OAuth sign-in never begins.

The gateway's redirect is the cause. For a managed MCP server, one that an administrator adds to Claude Desktop, an unauthenticated request has to receive HTTP `401`. A redirect to a sign-in page doesn't start sign-in. The rule applies to whatever answers the request, whether that is the MCP server itself or a gateway in front of it.

Sofia changes the gateway so that requests to the MCP endpoint without credentials get `401` instead of a redirect. Claude Desktop can then begin the OAuth flow and open the browser when the user clicks **Add**.